**I connected Zoho Books, so why is Claude still asking me for exports during the month-end close?**

The Zoho Books connection has no report endpoint and no bank-feed endpoint, so the month-end-prep skill in Anthropic's small-business plugin takes the profit and loss statement (P&L) and the payout match from exports. Even when Zoho Books is connected, Claude asks for the Profit and Loss export and a bank statement. The connector still does a good part of the work. The skill treats Zoho Books as a ledger of record with a document register of invoices, expenses and purchase orders. It also supplies bank balances with an uncategorised count, and that count is the attention signal Claude uses to flag items needing review. The mapping is in `reference/zoho-books-reconcile.md`.